`/tmp/tear-sheet/` is the directory where the Corp Dev reference of the S&P Global tear-sheet skill has Claude save query results immediately after each query. The intermediate files are:

```
/tmp/tear-sheet/company-profile.txt
/tmp/tear-sheet/financials.csv
/tmp/tear-sheet/segments.csv
/tmp/tear-sheet/relationships.txt
/tmp/tear-sheet/valuation.csv
/tmp/tear-sheet/peer-comps.csv
```

Claude skips `segments.csv` when no segment data is returned. Ownership data gets no file of its own; if it is available, it is included in `company-profile.txt`.